Midway through a shift, a restaurant ordering assistant on Claude Fable 5.1 receives `role: "system"` messages such as "the salmon is sold out." Its transcript table saves only user and assistant rows. After a reload those notices are either gone or regenerated from the current menu, with different wording.

Both outcomes break preserved thinking, in which the Claude API checks that everything before a replayed `thinking` block is unchanged. A mid-conversation system message re-rendered in place is diagnosed as `system_block_rerendered`. Several of them dropped is `system_blocks_stripped`, which also happens when a sub-agent's transcript is replayed without them. The transcript store has to keep system messages along with the other turns, in position, and replay them verbatim. When the salmon returns, the assistant appends a new system message and leaves the old one as it was.